**Per-token prices are the wrong comparison between Claude models**

Two rate cards side by side don't tell a developer which Claude model to choose. The comparison that Claude Platform users should make is what each finished piece of work costs, a measure called cost per completed task. It also settles upgrade questions. Anthropic's internal coding tests found that most upgrades, though not all, were cheaper per solved task. Since a new version can move the number either way, a trial on the workload's real tasks comes before any switch.